# Plan review: an Admin's draft for migrating from standalone Claude Design

An Admin on an Enterprise plan drafted steps for moving the organization's work into Claude before standalone Claude Design closes on December 14, 2026. The review comments follow each line.

**Draft: "I'll run 'Move everything' on Friday."**
An Admin can't start it. On Team and Enterprise plans, "Move everything" belongs to Owners and the Primary Owner. If an Owner doesn't see it, Claude Design and Artifacts both need to be turned on in Organization settings.

**Draft: "The Owner can use 'Move all your projects' instead."**
That option, like "Choose projects," covers only what the Owner owns. "Move everything" is the one that reaches all projects, templates, and design systems in the organization. After a full move that left items behind, its label changes to "Move what's left."

**Draft: "Start from the Artifacts page."**
Correct, in Claude on the web. Add a check that the right organization is selected for anyone who belongs to several. The entry points are "Move" in the "Claude Design lives here now" banner and "Move your projects" above the list. As a fallback, the Claude Design menu offers "Move from standalone…" or "Move"; it opens from "…" on the Design tile, or from "…" at the top right when the tile is absent.

**Missing from the draft: a check of the organization's data configuration.**
With the HIPAA-ready configuration, an owner has to turn on Artifacts and Design before projects move, and moved projects and design systems fall outside the Business Associate Agreement (BAA), so they must hold no protected health information (PHI). With zero data retention (ZDR) for Claude Code, an owner has to turn on artifacts, which ZDR doesn't cover; leaving them off means downloading projects before the closing date.